# Pre-Departure Checklist: Leaving a Hillclimb to Run While You Are in Meetings

`/claude-api hillclimb` iterates on a Claude-powered app against an eval, and between check-ins it works autonomously. Settle these four items before you step away.

1. **Know how long one pass takes.** A pass over the full set is N cases × R reps (repetitions per case) on your chosen model. With 60 cases and 3 reps, that is 180 runs. Get the approximate minutes for a pass before committing to any number of rounds.

2. **Pick when you want to hear back.** One answer sets both the stopping condition and the check-in cadence:
   - *Until plateau* is the recommended option and continues until gains flatten or a guardrail metric regresses outside noise.
   - *N rounds* runs the number you type, reports, and asks whether to go on.
   - *One round at a time* asks again after each report. It suits steering every change, so it is a poor fit for a day away from the keyboard.

3. **State what must stay untouched.** You can grant the broad scope "whatever moves the target", but you will still be asked for an off-limits list. That list is a hard constraint, binding even when an edit looks helpful. Common entries are a tone requirement, a compliance disclaimer or a contractually required tool.

4. **Approve the harness after your last edit to it.** `_state.json.harness_paths` lists, relative to the repository, the runner script, the grader and any other file the eval command executes. If any listed file differs from when you last ran the runner with `--approve-harness`, the runner refuses to start. This gate only detects changes in the files it digests. The actual boundary is the session allowlist for the runner command.